Amara built a code-review plugin for Claude Code and wants all of engineering to use it. Her ticket to IT has sat unanswered for three weeks, and she wonders whether she has to keep waiting.

She doesn't. A company-wide Claude Code plugin rollout involves three parties: the marketplace owner who keeps the plugin catalog (Amara), an administrator who controls managed settings, and each person who uses Claude Code. The rollout can run without the administrator. In that case, each person adds the marketplace and installs the plugin themselves in a session, for example:

```
/plugin marketplace add your-org/your-marketplace
/plugin install code-formatter@your-marketplace
```

For a private git repository, each engineer needs read access with credentials already stored. If IT joins later, the administrator can register the marketplace and enable its plugins for everyone.